`/claude-api managed-agents-secure`, a subcommand of the `claude-api` skill bundled with Claude Code, begins by fetching the guide "Secure your Managed Agents deployment". It then reads the Claude Managed Agents (beta) agent, its recent sessions and scheduled deployments, and the environments and vaults they use. Unless you ask it not to, it also searches the files in the current folder for text that looks like a secret key. Only the names of matching files are listed.